A contractor has been asked to add a custom picture feed to a Windows conferencing app and does not know what class Zoom expects her to write. The Zoom plugin in Anthropic's knowledge-work-plugins repository answers this in its "Send Raw Video" example: a custom video source for the Zoom Video SDK is a C++ class derived from `IZoomVideoSDKVideoSource` that overrides five callbacks. The example header includes `zoom_video_sdk_interface.h` and uses the `USING_ZOOM_VIDEO_SDK_NAMESPACE` macro.

```cpp
#include "zoom_video_sdk_interface.h"

USING_ZOOM_VIDEO_SDK_NAMESPACE

class VideoSource : public IZoomVideoSDKVideoSource {
public:
    void onInitialize(IZoomVideoSDKVideoSender* sender,
                      IVideoSDKVector<VideoSourceCapability>* support_cap_list,
                      VideoSourceCapability& suggest_cap) override;
    void onPropertyChange(IVideoSDKVector<VideoSourceCapability>* support_cap_list,
                          VideoSourceCapability suggest_cap) override;
    void onStartSend() override;
    void onStopSend() override;
    void onUninitialized() override;
};
```

Her class needs all five: `onInitialize`, `onPropertyChange`, `onStartSend`, `onStopSend` and `onUninitialized`.